A cut of over 87% in customer support resolution time and a gain of over 30% in decision-making accuracy are the two numbers that Anthropic attributes to one transportation company's adoption of Claude. The company is Lyft, which put Claude behind the AI assistant that supports its riders and drivers. Both figures come from Anthropic's published case study about Lyft, which summarizes them as "87% faster resolution" and "30% more accurate."